Status `409` on `/v1/organizations/webhooks` is returned for a request that would make two enabled organization webhook endpoints share a URL. The rule concerns endpoints whose `state` is `enabled`. To receive more event types at an address you already registered, update the existing endpoint's `enabled_events`, and include the current types because an update replaces the whole list. Organization webhooks are a beta feature of the Claude API.